**Q: Is the description on a Bedrock memory store just an internal note for my teammates? I was going to paste our ticket number in there.**

No, the agent reads it too. In the Claude API beta on Amazon Bedrock, the `description` of a Managed Agents memory store (a named container for agent memories) is shown to the agent in sessions that attach the store, so word it to be useful to the agent. It is optional free text of up to 1,024 characters that describes what the store contains:

```json
{
  "name": "User Preferences",
  "description": "Per-user preferences and project context."
}
```

A ticket number fits better in the optional `metadata` parameter, which holds string key-value pairs for your own use.